**Preparing the claude-quickstarts Computer-Use Demo for development**

A developer who wants a working environment and a local Docker image for the Computer-Use Demo finds both commands in the CLAUDE.md of anthropics/claude-quickstarts. Setting up the environment is handled by a shell script:

```bash
./setup.sh
```

Building the image uses the current directory as the build context and gives the result a local tag:

```bash
docker build . -t computer-use-demo:local
```

That tag, `computer-use-demo:local`, is also the name the guide's `docker run` command uses.